`ZOOM_CLIENT_ID`, `ZOOM_CLIENT_SECRET` and `ZOOM_SECRET_TOKEN` are the three environment variables that the Zoom plugin for Claude's quickstart for Realtime Media Streams (RTMS) places in a `.env` file. The client ID and client secret are both copied from the Zoom app's App Credentials. The third value is the webhook token, found under Feature → Webhook.

```bash
# .env file
ZOOM_CLIENT_ID=your_client_id          # From App Credentials
ZOOM_CLIENT_SECRET=your_client_secret  # From App Credentials
ZOOM_SECRET_TOKEN=your_webhook_token   # From Feature → Webhook
```